**Q: Want to give my Claude plugin to just two colleagues, not the whole company. Possible?**

Yes, if you're on a Team or Enterprise plan. Select Share, and you can give the plugin to specific people. A plugin here means a group of files that teaches Claude a particular job, such as scoring renewal risk for an account.

Share is a Team and Enterprise option, and your colleagues won't get the plugin automatically just because you built it. Other routes exist as well: you can share it as a `.plugin` file or host it on GitHub so teammates can get your updates. Having an admin provision it is the route for distributing it across the organization.